**The `Authorization` header at a gateway in front of the Claude API**

`Authorization`, when it carries a gateway's token next to an API key in `X-Api-Key`, should be removed by the gateway before the request is forwarded, because the Claude API expects one credential for each request. In Anthropic PHP SDK v1 (API version `2026-10-21`), the client side of this setup takes the gateway token as `authToken`. A middleware then adds `X-Api-Key`, with no `withoutHeader` call in it.

```php
$client = new Client(authToken: $token);
```